**Q: `Invites` has a `Delete` method, so I expected `ServiceAccounts.Delete` in the Anthropic Go SDK too. Where is it?**

The beta service `client.Beta.Organization.ServiceAccounts` lists no `Delete` method. What it has is `Archive`, alongside `New`, `Get`, `Update` and `List`.

`Archive` takes a context, the service account ID as a string, and an `anthropic.BetaOrganizationServiceAccountArchiveParams` body. It archives the service account with POST /v1/organizations/service_accounts/{service_account_id}/archive.

```go
// body is an anthropic.BetaOrganizationServiceAccountArchiveParams
account, err := client.Beta.Organization.ServiceAccounts.Archive(ctx, serviceAccountID, body)
```

The result is the `*anthropic.BetaServiceAccount` itself, which is the type that `Get` and `Update` return as well. Note the HTTP verb: archiving is a POST to the `/archive` path, whereas deleting an invite is a DELETE request.